**Planning a document Q&A app on Google's managed Claude. I need cached prompts, cited answers, and ideally faster responses. Covered?**

Prompt caching and citations are both supported on Claude Models on Google Cloud (Google managed). Fast mode is available too, but only on supported models, so confirm yours qualifies.

Beyond those, the offering supports the Messages API, thinking, structured outputs and tool use. The supported tools include the Bash, browser use, computer use, memory, text editor and web search tools. Resumable Messages is supported in beta.

One limit matters for a document app: the Files API and URL sources for images and documents aren't supported. For any other feature, its own documentation page shows whether this offering supports it.